**Three capacity questions before launch day**

*Does running Claude Opus 5.5 and Claude Opus 5.6 side by side give separate allowances?* No. On the Claude API the two models share rate limits, custom ones included.

*Should a high-volume workload move all at once?* Shift it in stages, because Claude Opus 5.6 has a ramp limit of its own.

*Can an existing commitment be counted on?* Plan capacity separately. Organizations coming from Claude Opus 4.8, 4.7, 4.6, 4.5 or 4.1 should know that Claude Opus 5.6 doesn't support Priority Tier.